Hannah maintains a coaching app for sales teams and wants her own code to run when someone in a Zoom meeting begins or ends presenting, without editing the event listener class for each new use.

The Windows Meeting SDK example in the partner-built Zoom plugin, from Anthropic's knowledge-work-plugins repository, passes that code in through the constructor of `MeetingShareCtrlEventListener`. It accepts two optional callbacks, both defaulting to `nullptr`. The `ShareStartedCallback` is a `std::function<void(unsigned int)>` and receives the user ID of the person sharing. The `ShareStoppedCallback` is a `std::function<void()>` and takes no arguments. The listener checks that a callback is set before calling it.

```cpp
using ShareStartedCallback = std::function<void(unsigned int)>;
using ShareStoppedCallback = std::function<void()>;

MeetingShareCtrlEventListener(
    ShareStartedCallback onStarted = nullptr,
    ShareStoppedCallback onStopped = nullptr
);
```

The example supplies lambdas that call `startShareCapture()` and `stopShareCapture()`, its functions for beginning and ending capture.